Employees at a software consultancy keep adding plugin sources from random Git repositories to claude.ai, and the platform team ends up debugging plugins it has never seen. Ines, an Owner, wants only the team's maintained repositories accepted.

Claude Team and Enterprise organizations can limit plugin marketplaces with an allowlist, a blocklist, or both; neither is set by default. Once Ines sets one, Claude checks every Git repository someone adds as a marketplace in claude.ai and refuses those the lists don't permit. A repository appearing on both lists is refused.

Some things escape the check in claude.ai, including Anthropic-built marketplaces under **Browse Anthropic sources**, marketplaces added before the lists were set or changed, which stay in place, and uploaded plugins. The lists go under **Managed settings** at **Organization settings > Claude Code**, and Claude Code applies them to its own marketplaces too.